To weigh a concern about a test suite for a Claude prompt or model, its owner needs three things from the reviewer. One is the observation itself, another is the reason it could matter, and the last is a single concrete change that would address it. With those in hand the owner, not the reviewer, chooses to act or to leave things as they are. An item written this way is a useful eval audit finding, framed as an observation and a suggestion.